The CopilotKit finance assistant quickstart in anthropics/claude-quickstarts can be set up fastest, according to its README, with one command run from the quickstart's own directory:

```sh
claude "walk me through setting up this demo"
```

Claude Code reads the project's CLAUDE.md file and guides the user through three stages: the prerequisites, provisioning, and the first conversation with the agent.